Who can see the private key of a certificate authority (CA) that you give to a Claude Enterprise MCP tunnel? Everyone with read access to Secrets in the tunnel's Kubernetes namespace, or to the `data/` directory of a Docker Compose install. That exposure is why the company CA stays out and a CA made solely for this tunnel goes in. It's also why **Replace your own CA** is restricted to deployments that were given both a CA and its key; installs that supplied no certificate, or only a server certificate, follow other procedures.